**Is Claude Managed Agents a ready-made assistant that I just switch on for my team?**

No. Claude Managed Agents is a suite of APIs for building production-ready agents. You, as the developer, define three things: the tools, the environments and the success criteria. Claude Academy presents it as the way to build your own multiplayer agent and introduces it in "What is Claude Managed Agents?" within the collection "Building effective human-agent teams." If you are looking to start without building your own agent, that collection describes another route, Claude Tag. With Claude Tag, you check that it has been added to your Slack channel and send it a message.